Code that parses Cowork session counts for Chat and Cowork unified (Cowork's features in claude.ai chat) has to accept null in three places. These are the plugin total `plugins_used_count`, the distinct counts of connectors, plugins, sessions and skills, and the file-edit counts: `file_edit_count`, `edit_tool_count`, `write_tool_count`, `notebook_edit_tool_count`, `multi_edit_tool_count` and `sessions_with_file_edits_count`. Six fields never return null: `message_count`, `action_count`, `dispatch_turn_count`, `skills_used_count`, `connectors_used_count` and `artifacts_created_count`. All of them sit in `chat_cowork_unified_metrics.sessions`, from the Claude Enterprise List User Activity endpoint (`read:analytics` scope).